**`LegacyEnumSchema`**

`LegacyEnumSchema` is the name that SEP-1330, a Model Context Protocol (MCP) proposal created on 2025-08-11, gave to the earlier enum form. It has a required `enum` array and an optional, non-standard `enumNames` array holding display titles for those values. Its doc comment points to `TitledSingleSelectEnumSchema` as the type to use and warns that the interface will be removed in a future version. The TypeScript definition as accepted:

```typescript
/**
 * Legacy: Use TitledSingleSelectEnumSchema instead.
 * This interface will be removed in a future version.
 */
export interface LegacyEnumSchema {
  type: "string";
  title?: string;
  description?: string;
  enum: string[];
  enumNames?: string[]; // Titles for enum values (non-standard, legacy)
}
```

The current MCP specification is authoritative over this historical definition.